Kwame agrees with Claude: the red-marked comment on his pull request points to a real null-handling bug. He is about to edit the file and wonders whether he also has to close the comment by hand.

Code Review, the managed service in which Claude reviews GitHub pull requests, can take care of that. Kwame changes the code and pushes. The next review of the pull request resolves its own earlier thread when it judges the issue fixed.

He should check one thing first. The red marker means Important, a bug that should be fixed before merging. If PR Steward is on the pull request, it can push its own fix for an Important finding. In that case Kwame should pull the branch before he starts working, so that he sees any fix PR Steward has already pushed.